**Server-wide defaults for MCP tools**

Tools from an MCP server are enabled by default in the beta Claude Managed Agents API when `enabled` is left unspecified, because that optional field defaults to true. The example changes the default to false. An optional `permission_policy` can likewise set the default policy for every tool from the server. Both fields belong to `BetaManagedAgentsMCPToolsetDefaultConfigParams`, whose resolved counterpart is `BetaManagedAgentsMCPToolsetDefaultConfig`.

```json
{
  "enabled": false
}
```